**The browser toolset in the Anthropic TypeScript SDK**

`browser_toolset_20260801` is a toolset, which means one entry in the `tools[]` array that declares a whole family of member tools. When Claude calls a member, the reply contains a `tool_use` block. Its `name` is the member, such as `navigate`, `screenshot` or `left_click`, and its `toolset_name` is `'browser'`.

The members can be grouped by purpose:

- Navigation and tabs: `navigate`, `list_tabs`, `new_tab`, `switch_tab`, `close_tab`
- Reading: `read_page`, `get_page_text`, `read_console`, `read_network`, `find`
- Forms and files: `form_input`, `file_upload`
- Viewing and scrolling: `screenshot`, `zoom`, `scroll_to`, `scroll`
- Mouse: `left_click`, `right_click`, `middle_click`, `double_click`, `triple_click`, `hover`, `left_click_drag`, `left_mouse_down`, `left_mouse_up`, `mouse_move`
- Keyboard: `type`, `key`, `hold_key`
- Other: `wait`, `javascript_exec`

The TypeScript SDK does not control a browser itself. It includes neither a browser driver nor a URL policy. What it provides, among its beta helpers, is the abstract class `BetaAbstractBrowserToolset20260801`. A developer subclasses it to write a driver, the code that carries out each member's action against a real browser. The `anthropics/claude-quickstarts` repository on GitHub holds an example driver for the Chrome DevTools Protocol.

Between the model's request and the driver sit checks that the developer supplies and the SDK runs. A `navigate` call passes through `urlPolicy`, and a `file_upload` call passes through `filePolicy`. After that, `confirm` runs, and it runs on every call regardless of the member. Only then does the call arrive at the driver.